**Using the wait before your first link**

A few minutes should pass between your last save on a Linked billing app (Claude Platform, beta) and linking a customer, since changes can need that time to arrive at `auth.claude.com`, Anthropic's authorization server. Spend it confirming the setup. `billing:attribution` should be on under **Permissions**, along with **Offline access** if you want refresh tokens. **Client authentication** should list your identity provider, **Expected audience**, operator service account and default workspace. There should be no warning that the app can't authenticate. All of this is visible on the app's page in the Claude Console.